**What happens if I leave out `default_config` on the agent toolset?**

*A teammate's agent definition has only the toolset type and nothing else. I thought a config block was mandatory, or that the tools would stay off without it.*

Neither is true. In Claude Managed Agents (beta), `default_config` on the `agent_toolset_20260401` entry is optional. This Python value is valid:

```python
tools = [{"type": "agent_toolset_20260401"}]
```

On the Claude API, that enables the agent toolset with the default permission policy, `always_allow`, so its calls run without a check. Add `default_config.permission_policy` when you want `auto` (the server decides per call) or `always_ask` (each call waits for approval). Amazon Bedrock differs: a toolset sent with no policy gets `auto`, or `always_ask` where `auto` isn't available.